A failed OAuth token refresh leaves a Claude Managed Agents (beta) session unable to authenticate with its Model Context Protocol (MCP) server. So does a credential from the session's attached vault that the server rejects, or a server that requires authentication when no configured credential matches it. All three situations surface as a `session.error` event, and the error type in that event is `mcp_authentication_failed_error`.